Dispatch, the retired limited beta in Claude Cowork for messaging Claude from a phone, gives users a window to keep their data. For at least 30 days after the retirement notice appeared in Dispatch, a user can copy the data to a project, download it, or do both. The plan and the organization's restrictions determine which choices are available. Copying and downloading both leave the data in Dispatch unchanged and delete nothing. Dispatch memory and chats move only if the user chooses to move them.